Kwame, who leads a small team building a ticketing site, has already moved the Anthropic key out of his workflow file. An access token for another service is still written there in plain text, and he asks whether the same care applies to it.

It does. The README of the Claude Code Base Action, a GitHub Action that runs Claude Code in workflows, says that using GitHub secrets instead of hardcoded values "applies to all sensitive values including API keys, access tokens, and credentials." The pattern it shows for the API key is a reference to a stored secret:

```yaml
anthropic_api_key: ${{ secrets.ANTHROPIC_API_KEY }}
```

Kwame treats the token the same way: he stores it as a repository secret and references it from the workflow. The README adds one more recommendation, which is to always use short-lived tokens when possible.